Text messages from a neighbourhood bulletin service are composed by Claude and sent through a tool. The developer wonders what happens if Claude declines a request after it has already begun filling in the message, since nobody wants a fragment delivered to subscribers.

On the Claude API such a turn ends with `stop_reason` set to `refusal`, and a refusal can cut a `tool_use` block off mid-input. In a streaming TypeScript tool runner (`client.beta.messages.toolRunner` with `stream: true`), the rule is to break out of the outer loop and never run that turn's tools.

```typescript
for await (const messageStream of runner) {
  for await (const event of messageStream) { /* display */ }
  const message = await messageStream.finalMessage();
  if (message.stop_reason === "refusal") break;
}
```

Zod validation is no substitute, because a cut-off input can still match the schema. The explicit check matters on `@anthropic-ai/sdk` releases before 0.121.0, which run that turn's tools anyway.